To have Claude Code's PR Steward work on a github.com pull request from another service's bot, the `steward:` block in `.claude/skills/steward/SKILL.md` must list that bot on the default branch, and an Owner should confirm that **Steward** is **On** or **On (including drafts)** for the repository. A repository's first `steward:` block calls for a wait of up to an hour. Finally, an account with write access comments `@claude steward`. These steps answer `PR Steward didn't start: a bot opened this pull request`. GitHub Enterprise Server and pull requests from `claude[bot]` are exceptions, where failing checks are yours to fix.